On a film production's scheduling system, one agent hands tasks to a location scout, a casting helper and an equipment-rental agent. The rental agent was just changed to wait for the producer's approval, and the developer drafts an update to the lead agent that mentions only the rental agent's new version.

That draft would drop the other two. In Claude Managed Agents on Amazon Bedrock (beta), the lead is a coordinator, the only multiagent type available there, and an update to a coordinator replaces its agent list. The request must carry the whole list: scout, casting helper and rental agent.

The update is still needed, because the approval change doesn't reach the coordinator's new sessions until the coordinator names the new version. The scout and casting entries should keep their `version` (C#, Go: `Version`), since an entry without one moves to that agent's latest version.